Five ratios are reported side by side for the current and prior period, with the change given in percentage points (pp): gross margin, operating margin, net margin, operating expenses (OpEx) as a percentage of revenue, and effective tax rate. A sixth metric, revenue growth, has no current or prior entry and is shown as a single percentage. Together they make up the key metrics summary template that Claude fills in under the financial-statements skill, from Anthropic's finance plugin in anthropics/knowledge-work-plugins.